**I'm setting up a scheduled job that runs Claude Code overnight. Nobody will be awake to click "allow". What should I pass?**

Add `--permission-prompts none` to your `claude -p` command. The flag is meant for runs where no one is around to answer permission prompts, and a scheduled job is the typical case. It combines with a permission mode, as in this unattended task in auto mode, where a classifier reviews most actions:

```bash
claude -p "Update the dependency pins and run the tests" --permission-mode auto --permission-prompts none
```

The flag doesn't approve everything. After your permission rules and mode apply, a call that still needs approval is denied unless a `PermissionRequest` hook allows it.